**Could we later reassign our Enterprise Frontier Safeguards bucket to a second Anthropic organization?** *Planning ahead on Claude Platform on AWS.*

Don't plan on it. Once a workspace uses your bucket, the bucket is tied to that organization and its storage destination can't be deleted. Treat the tie as permanent.

Other bucket choices under Enterprise Frontier Safeguards (EFS, in beta) are similarly hard to reverse. After you save a bucket under **Safety Case and Transcript storage**, the setting for the data your team reads, you can't clear it while the workspace is on EFS. To move the workspace to another bucket, ask your Anthropic account team first. The same goes if the Claude Console refuses your bucket: contact them before you connect another one.